**Two of us reviewed the prompt-building code line by line and it looks stable, yet Claude API cache reads stay at zero. What could a review have missed?**

Some prompt-caching bugs show up only in the bytes that get sent. The cache key comes from the exact rendered prompt, and source code can look deterministic while its output varies. Typical culprits are nondeterministic serialization, a library that reorders keys or fields, and a value that stays constant within one request but changes between requests.

Comparing real payloads exposes all of these. Log several consecutive request bodies in full, remove the `cache_control` markers, and diff neighboring pairs. The earlier prompt should be an exact prefix of the later one, and the first mismatch in that overlap is your bug.